**Session costs in our coding product look high on Claude Fable 5.2, although the main conversation is short. Where's the money going?**

Subagents are a likely place to look. These are the helper agents that the model delegates pieces of work to, and they can account for a large part of what a session costs. How much Claude Fable 5.2 delegates isn't fixed: it depends on your harness, meaning the agent setup around the model, and on the tasks you give it. In an agentic coding product whose prompts invite delegation, Claude Fable 5.2 delegates readily. Reread your prompts for wording that encourages handing work off, and set expectations for subagents there.